**Our schema has a custom keyword. Could that break fallback silently?**

*The primary model accepts it and no validation error has ever come back. Claude API, structured outputs, server-side fallback beta.*

It could. If the requested model or a fallback model is later than Claude 5.5, a request whose schema the API can't enforce on the fallback model may end at the refusal, with no further attempt. A keyword that isn't part of JSON Schema is one cause. Exceeding the fallback model's schema limits is another, and those limits are stricter on Claude 5.5 and earlier models.

The absence of errors proves little, because the API doesn't reject these requests up front. This holds for streaming and non-streaming calls and for strict tool use too, so check the schema against each fallback model.